Oleg is on call when a job that fetches a skill revision starts failing. The log line says only "400", because the script records the HTTP status and throws away the rest of the response.

The detail he needs is in the response body. For the Claude API's Get Skill Version endpoint, `GET /v1/skills/{skill_id}/versions/{version}`, the specific error code is the value of `error.details.error_code`. Two codes are defined for this endpoint, `organization_on_hold` and `claude_code_key_creator_not_member`, and both use HTTP status 400. Oleg should change the script to parse the body, follow `error`, then `details`, then `error_code`, and log that value beside the status. The script should also handle the general HTTP errors, which any method can return.